**Q: Finance wants me to promise that a Claude Managed Agents session never spends past its budget. We use async tools. Can I sign off on that?**

Not as an exact ceiling. In the Managed Agents beta, reaching the cap of a session budget stops new calls from running, but it doesn't stop work already under way. Scripts and calls that are open at that moment can continue, and they keep adding to the list cost until they end. Approvals count as well: if a call is waiting for your permission and you allow it at the cap, it still runs. Tell finance that the final list cost can land above the cap by whatever that open work adds. Also check the unit when you set the amount, because it is in cents: "500" means $5.